A reviewer who wants the actual files of an older plugin release in a Claude Enterprise organization can get there in steps. The history comes from `GET /v1/organizations/plugins/{plugin_id}/versions`. Adding `/{version}` to that path retrieves the chosen entry, and adding `/{version}/content` downloads what it contains. If the review leads to a fix, the corrected release is uploaded with `POST /v1/organizations/plugins/{plugin_id}/versions`. These four calls are the plugin versions resource of the Plugins API.